A solo developer has his tickets linked to Claude but keeps no wiki and no mockups. He wonders whether drafting a feature spec will stall until he sets up more integrations.

The write-spec skill in Anthropic's product-management plugin names three placeholder connectors and uses each one only if it is connected. From **~~project tracker** it looks for related tickets, epics or features, existing requirements or acceptance criteria, and dependencies. From **~~knowledge base** it looks for research documents, prior specs, design docs, user research findings, meeting notes and decision records. From **~~design** it pulls mockups, wireframes, design explorations and design system components.

If these tools are not connected, the skill tells Claude to work entirely from what the user provides and adds: "Do not ask the user to connect tools — just proceed with available information."